The `stream_voice_assistant_websocket.py` script in the ElevenLabs <> Claude cookbook, in Anthropic's claude-cookbooks repository, demonstrates four implementations that the cookbook describes as production-ready. It records from the microphone in real time with sounddevice, holds a continuous conversation with context retention, uses WebSocket-based streaming for minimal latency, and has a custom audio queue for seamless playback.